**Working a Safety Case from first look to close**

An administrator with `roles/claude.admin` on Claude Models on Google Cloud (Anthropic managed) can look over Safety Cases using reads alone. Browsing cases with `GET /v1/compliance/review/cases` uses `complianceReviewCases.list`, opening one with `GET /v1/compliance/review/cases/{id}` uses `complianceReviewCases.get`, and checking notices with `GET /v1/compliance/review/notices` uses `complianceReviewNotices.list`. Just one compliance route writes anything, and calling it closes the case. That route is `POST /v1/compliance/review/cases/{id}/respond`, authorized by the IAM permission `complianceReviewCases.update`.